**Writing a router across Claude models. Need the IDs whose tool-call notes aren't plain text.**

These nine write progress updates (a beta Claude API feature: notes that introduce tool calls) as `thinking` blocks:

- `claude-fable-5-2`, `claude-fable-5-1`, `claude-fable-5`
- `claude-mythos-5-2`, `claude-mythos-5-1`
- `claude-opus-5-6`, `claude-opus-5-5`
- `claude-sonnet-5-6`, `claude-sonnet-5-5`

Any model outside that list puts such notes in `text` blocks.

Three of the nine split their notes by length. On Claude Opus 5.6, Claude Sonnet 5.6 and Claude Sonnet 5.5, a note becomes a progress update only when it runs longer than a sentence or two; briefer remarks remain `text`. For those three, your router should read both block types to capture everything Claude says between tool calls.